**Skills**

Skills teach Claude how to do something your way. A skill is made of reusable instructions, scripts, and resources, and Claude loads them when they are relevant to the work at hand. In the Claude apps, Skills are the match for a person who says, "I want Claude to do this task the way my team does it."